**Returning to a page of sessions already passed**

Someone reviewing Claude Managed Agents (beta) sessions clicks ahead twice, then wants the earlier results again. The application doesn't have to restart the listing from the top. It takes the backward cursor from the current `GET /v1/sessions` response and repeats the request with that cursor in the `page` parameter, exactly as it does when moving forward. The cursor is named `prev_page`, and when it comes back `null` the reviewer is on the first page.